The startup message `required variable CMA_PG_USER is missing a value` from `docker compose up` calls for different handling depending on the kind of self-hosted Claude Managed Agents install. For a new install of the development Compose stack, put this line in `.env`:

```text
CMA_PG_USER=cma_server
```

Then start the stack again:

```bash
docker compose up --build -d
```

For a stack that is being upgraded, don't add the line. Follow the upgrade fix for a missing `CMA_PG_USER` instead.